Custom transports are permitted by the Model Context Protocol (MCP) in revision 2026-07-28: clients and servers MAY implement additional transport mechanisms, beyond stdio and Streamable HTTP, to suit their specific needs. This is possible because MCP is transport-agnostic. The condition on the channel is that it supports bidirectional message exchange.